Three iterations is the limit that applies when a Claude Managed Agents outcome is defined without stating one. An outcome is a deliverable that the harness grades against your rubric while the agent revises. If the work needs more rounds, the limit can be raised as far as 20. The setting is the optional `max_iterations` field on the `user.define_outcome` event, written in Python as, for example, `"max_iterations": 5`.